**Three tiers for auditing a task set: a comparison**

An eval's harness and grader are code that can be read from start to finish, but its task set may run to hundreds or thousands of items. For that reason the eval-audit-and-sweep skill, in Anthropic's anthropics/cwc-workshops repository, tells Claude not to read every task inline and to work in three tiers.

| | Tier 1 | Tier 2 | Tier 3 |
|---|---|---|---|
| Method | Programmatic checks | Stratified sample, read closely | Per-task LLM auditor |
| Coverage | The full set | Roughly twenty to fifty tasks | Every task, for sets beyond a few hundred items |
| Cost note | Cheap | None stated | Roughly N cheap-model calls; ask the user first |

**Tier 1** is a short script reporting exact- and near-duplicate rate, label or category balance, length distributions for prompts and expected answers (when applicable), schema validity, missing-field counts and malformed rows. It is exhaustive and works at any set size.

**Tier 2** stratifies by category or difficulty labels where those exist and otherwise samples uniformly at random. The checklist's per-task checks apply to this sample, not to the whole set. Claude also recommends that the user read a handful of tasks, because a second pair of human eyes catches what no checklist does.

**Tier 3** makes one isolated model call per task with a tight audit prompt, collects a structured verdict from each call and aggregates them. The skill describes it as an automated form of the approach behind public re-annotation efforts such as MMLU-Redux and SWE-bench Verified. Its cost is usually small beside the eval's own inference cost, but the budget belongs to the user, so Claude offers an estimate before running it.